**Stores, keys, lists and records**

Key-value stores are the subject of four tools in a web scraping plugin offered through the Claude marketplace on claude.com. One tool name refers to the store alone, and the others add the endings `-keys`, `-list` and `-record`. That plugin is Apify, and the exact identifiers are `get-key-value-store`, `get-key-value-store-keys`, `get-key-value-store-list` and `get-key-value-store-record`, all of which start with `get-`.